Kwame maintains a machine-wide list of trusted server keys on his company's Windows PCs, plus a file of keys that he has revoked. He notices that Claude Desktop's connections to older servers seem to consult neither.

Those hosts are probably on Claude Desktop's built-in SSH client. When it connects an SSH remote session, its host key check reads the user's `known_hosts` file alone. It doesn't read the system-wide file or a `RevokedHostKeys` file.

To use `ssh`'s own check, Kwame moves the hosts to the OpenSSH client. On devices with a usable client, which is Microsoft OpenSSH 9.4 or later unless `sshClientPath` is set, he sets `sshTransport` to `system-openssh`. Users can't move a host by editing its saved connection.